All of the Claude traffic from a farm-equipment dealer's parts-lookup assistant goes through a cloud platform. The company has never used `api.anthropic.com` directly. Now mechanics have asked to log in to the parts portal with their Claude accounts, and the developer is looking for the place to register the portal.

Signing in with Claude (in beta) needs an OAuth app, and that app is created in a Claude Console organization on the first-party Claude API, `api.anthropic.com`. A company that uses Claude only through a cloud platform creates a separate organization on the Claude API for the app.

So the developer's first task is that new organization, and a claude.ai organization is not a substitute. Holding the Admin role there, she opens the **OAuth apps** page at https://platform.claude.com/customers/oauth-apps and clicks **Create**.